**Capturing the browser viewport**

Capturing what is currently in the browser's viewport is a job handled by one tool in the browser toolset of the Claude Platform's beta Messages API. A particular tab can be picked through the optional `tab_id` parameter, and leaving it out captures the active tab. The input object for this capture is `BetaBrowserScreenshotInput`, and the tool that takes it is named `screenshot`.

```json
{ "tab_id": "<tab_id>" }
```